**Q: To pull up my own Zoom recordings for a given week through MCP, I think I can pass "me" as the user. Correct?**

Yes, that is how the Zoom plugin's zoom-mcp skill shows it. The Zoom MCP server's `recordings_list` tool lists recordings by user and date, and the skill's example sets `userId` to "me", gives a date range with `from` and `to`, and sets a `page_size`:

```text
recordings_list
  userId: "me"
  from: "2026-03-01"
  to: "2026-03-06"
  page_size: 50
```

Here the range runs from March 1 to March 6, 2026, and the page size is 50. In the skill's recording-oriented path this is the first step, followed by a call to `get_recording_resource`.